**External Storage `id`**

The `id` of an External Storage object (a bucket in the organization's own cloud account, registered through the Claude API's beta Create External Storage method) starts with `estrg_`. One case differs. Through Claude Platform on AWS, storage whose `provider_config.type` is `aws` uses its bucket ARN as the ID, and `<partition>` in that ARN is the partition of the bucket's region.

```text
estrg_01SDCCSbTxrXDpWc1phhtcfK
arn:<partition>:s3:::<bucket_name>
```